A 404 is the result when an ordinary key tries to read a plugin marketplace under an organization other than its own. An Admin API key with just the `read:plugins` scope, for instance, may name only its own organization. The exception is a key with `read:org_audit` or `read:compliance_org_data` that was created for all of a parent's linked organizations. This rule governs the `organization_id` query parameter of Get Plugin Marketplace (`GET /v1/organizations/plugin_marketplaces/{marketplace_id}`), in the Claude API's beta Plugins API for Claude Enterprise organizations.